**Restarted the deployment, command returned. Done with that step? Helm, Claude Enterprise MCP tunnel, supplied server cert, moving to a new CA.**

Not yet. The restart that stops the old server certificate from being served has to run in each cluster:

```bash
kubectl -n mcp-tunnel rollout restart deployment/mcp-tunnel
```

After that, two things must be true before you move on. The rollout has ended, and this listing contains no old pod:

```bash
kubectl -n mcp-tunnel get pods -l app.kubernetes.io/component=gateway
```

If an old pod still appears, keep waiting. With several clusters, repeat the restart and the pod check in every one of them. The tool-call test of the tunnel follows once each install serves the certificate from the new certificate authority (CA).